Every team at a game studio needs a different model allowlist in Claude Desktop, and each artist has a personal gateway credential. The IT lead is drowning in device profiles, one per combination.

A bootstrap server fits this case: the studio hosts an HTTPS endpoint that returns each user's configuration, and devices find it through `bootstrapUrl`. That key, a string available since Claude Desktop 1.10628.0, names the HTTPS endpoint that returns a per-user JSON config overlay.

```json
{"bootstrapUrl": "https://config.example.com/bootstrap"}
```

Values from the response override local settings and become read-only. The key goes in an MDM profile or the local configuration file and is ignored in the server's response. Since that response can set inference credentials and MCP servers, the endpoint is fully trusted, and its compromise should be treated as credential compromise.